**Check the host's time before blaming the rule**

Everything in the JWT matches the issuer and federation rule, but Claude Platform still refuses the exchange. A drifted clock on the machine running the workload can explain it, since Anthropic rejects an otherwise valid token in that case. Workload Identity Federation requires a future `exp` plus a past `nbf` and `iat`, and its only tolerance is the 30-second skew window.